Planning an MCP server for a shipping company, Lucas sketches a database table that records what each client saw on its last check. He fears that a restart would otherwise lose everyone's place.

For poll delivery he can drop the table. In the MCP Events extension (SEP-3415, Final, created 2026-10-05), the server holds no protocol-required state per client. Each `events/poll` request is self-contained: the client supplies the event name, arguments and cursor, so the server needs no memory of earlier polls.

A server SDK MAY still keep ephemeral derived state. Two examples are a poll-lease table that drives lifecycle hooks and a ring buffer of recent events for emit-only event types. Neither is required to answer a poll, both can be rebuilt, and neither is owed to any particular client.